An operations engineer at a logistics company notices two things about a Ruby worker that calls Claude. Its author wrapped every call in a hand-written timer to stop long waits, and the outbound proxy logs show an unfamiliar header named `X-Stainless-Read-Timeout`.

Both observations lead to the same release of the Anthropic Ruby SDK (anthropic-sdk-ruby). In version 0.1.0-alpha.1, dated 2025-04-08, the client gained configurable timeouts and began sending the `X-Stainless-Read-Timeout` header.

The header in the logs is therefore expected: the SDK's client sends it, and nobody on the team added it by hand. The timer wrapper duplicates something the client has offered since that alpha release, so the engineer can ask the author to configure the timeout on the SDK client and remove the wrapper.